A consultant is tidying up a client's stored service secrets with a script that renames each one through the Claude API. Before running it, she notices that some of the credential objects show `"read_only": true` while others show `"read_only": false`. That field decides where a change is made. A Claude Tag Bundle credential is a secret that a Bundle holds for an outside service, and one whose `read_only` is true is changed in claude.ai rather than through the beta Update Bundle Credential endpoint, `POST /v1/organizations/claude_tag/bundles/{bundle_id}/credentials/{credential_id}`.

She has the script check `read_only` first. It sends the update for credentials where the value is false, and it prints the `apc_` identifiers of the rest so that she can edit those in claude.ai.